**Q: For a Docker Compose MCP tunnel (Claude Enterprise), my deploy script uses `install` to drop certificate files into place. Fine for renewals?**

Change it to `cp`. The tunnel's proxy doesn't see a file that `install` or `mv` replaced, so it wouldn't pick up your renewed server certificate. From the install's deployment directory, copy the new files over the old ones:

```bash
sudo cp /path/to/tls.key data/tls.key && sudo cp /path/to/tls.crt data/tls.crt
```

Replace `/path/to` with the directory that holds the new `tls.key` and `tls.crt`. Check the new certificate before copying it, and repeat the copy on each install. If the script has already run with `install` or `mv` and the `mcp-proxy` log shows neither a reload nor a failure, create both containers again; they start with the new files.